Landscape designers at a garden-planning startup get proposals from a lead agent with a plant-selection helper and a pricing helper. Nobody has mentioned background jobs or spending limits, and the developer wonders whether silence means that extra features should stay off.

It doesn't. In Claude Managed Agents (beta), any agent that uses other agents should have dynamic workflows on. With them, the agent can write a program that runs many agents in phases in the background. Two reasons justify leaving them off: a decision not to use workflows, or a request to keep the agent's cost down. A general description of the job is neither.

```python
multiagent={
    "type": "multiagent_20261001",
    "subagents": {"type": "enabled",
                  "predefined_agents": [plant_picker.id, pricer.id]},
    "workflows": {"type": "enabled"},
}
```

The agent also needs a `system` line on when to start a run, and the session needs a budget. This type isn't accepted on Amazon Bedrock.